Enterprise Frontier Safeguards (EFS) on Google Cloud's Agent Platform is not currently available to an organization whose company has a Business Associate Agreement (BAA) with Anthropic. EFS, a beta offering for Claude models, stores encrypted copies of covered prompts and responses in the customer's Cloud Storage buckets. The condition here concerns a BAA signed with Anthropic itself, and it makes EFS unavailable for the organization on this platform.